**To see my agents in Claude Managed Agents, I pull `/v1/sessions` and work backward from there, right?**

There is a more direct route. Agents are their own resource in Managed Agents, created with `POST /v1/agents`, and a GET on that same path lists them. The `/v1/sessions` path lists sessions, each of which is started from an agent that already exists. For the agent list over raw HTTP, call `GET https://api.anthropic.com/v1/agents` with the common Managed Agents headers, which include the beta header `anthropic-beta: managed-agents-2026-04-01`.

```bash
curl https://api.anthropic.com/v1/agents \
  -H "Content-Type: application/json" \
  -H "x-api-key: $ANTHROPIC_API_KEY" \
  -H "anthropic-version: 2026-10-21" \
  -H "anthropic-beta: managed-agents-2026-04-01"
```